**Matching issuer, mapping and audience for Google Cloud**

For Google Cloud to exchange an identity token from Claude Tag's federated agent access, three things have to line up. Google must trust the issuer `https://identity.anthropic.com/agents`. The mapping must turn `assertion.sub` into `google.subject`, adding `assertion.tenant` as `attribute.org` if a condition or grant refers to it. And the token's audience must be the provider's complete resource name. You control that audience through what you type into the console field labeled **Workload identity provider**.